# How to page through every RBAC Role with curl

This procedure retrieves the complete list of RBAC Roles from the Claude API's List RBAC Roles endpoint, part of the beta organization API. It works only for Claude Enterprise organizations.

**Step 1: Request the first page.** Send a GET request with the API key as a Bearer token. The `anthropic-version` header appears here but is optional for this endpoint.

```bash
curl https://api.anthropic.com/v1/organizations/rbac_roles \
    -H 'anthropic-version: 2026-10-21' \
    -H "Authorization: Bearer $ANTHROPIC_API_KEY"
```

**Step 2: Choose a page size if 20 doesn't suit.** Without the optional `limit` query parameter, the page size is 20 items. Any value from 1 through 1000 is allowed.

**Step 3: Read the three top-level fields.** The roles are in `data`, an array of BetaRBACRole objects. The boolean `has_more` reports whether results remain beyond the current page. The `next_page` field holds either a cursor string or null. The cursor is opaque, so copy it exactly instead of interpreting it.

**Step 4: Send the cursor back.** Put the `next_page` token from the previous response into the optional `page` query parameter. Note the difference in names: the response calls it `next_page`, and the request calls it `page`.

```bash
curl "https://api.anthropic.com/v1/organizations/rbac_roles?limit=100&page=$NEXT_PAGE" \
    -H 'anthropic-version: 2026-10-21' \
    -H "Authorization: Bearer $ANTHROPIC_API_KEY"
```

Here `$NEXT_PAGE` is a shell variable that holds the token from the prior response.

**Step 5: Repeat until finished.** Collect each `data` array and keep requesting pages while `has_more` is `true`. Once it is `false`, no further results exist.